`claude_desktop_local_mcp_servers_disabled` appears in the `updates` array of a `ClaudeOrganizationSettingsUpdated` activity in the Claude Compliance API when an organization's Claude Desktop "Allow local MCP servers" setting changes. That setting determines whether members may add MCP (Model Context Protocol) servers that run on their computer. The value is inverted: true means the setting is off, and false or null means it is on.

```json
{
  "type": "claude_desktop_local_mcp_servers_disabled",
  "previous_value": false,
  "current_value": true
}
```